**Telling a contract review plugin what to accept and what to escalate**

For contract review in Anthropic's Legal Productivity Plugin, a legal team records which terms it prefers, which it can accept without escalating, and which must go to senior reviewers or outside counsel. These are called standard positions, acceptable ranges and escalation triggers. The sample entry for liability shows all three:

```markdown
### Limitation of Liability
- Standard position: Mutual cap at 12 months of fees paid/payable
- Acceptable range: 6-24 months of fees
- Escalation trigger: Uncapped liability, consequential damages inclusion
```

Such entries form the playbook, the core of the plugin's contract review system, which is written in `legal.local.md`.